**We're a small, trusting shop. Can I block just one bad MCP server in Claude Code? And if I decide to restrict nothing, is there anything to configure?**

For the first case, use the "denylist only" pattern. Add the server to `deniedMcpServers`, the denylist that blocks known-bad MCP (Model Context Protocol) servers. This pattern needs no other mechanism.

For no restrictions at all, don't deploy any managed MCP configuration, and users can add anything. That is Claude Code's default behavior. There is one thing to check: if your organization uses the Enterprise Admin Console, keep the **Allow local MCP servers** switch on.